Accountability for any decision that calls for judgment stays with people, even when AI agents work at every stage of development. What changes is where people look: they review the agent's flagged items at gates instead of beginning every stage from scratch. Teams get there gradually, prompting the steps manually at first and working toward a loop where accepting a stage's committed artifact fires the next gate. This is the advice of "The AI-native SDLC playbook", Anthropic's guide to the software development lifecycle.